Web searching, web fetching and asking the user questions are all switched off during a `/math-proof:solo` run, because the skill's frontmatter lists WebSearch, WebFetch and AskUserQuestion under `disallowed-tools`. What it allows is limited to Read, Write, Edit, Glob and Grep, together with `Bash(mkdir *)`, `Bash(cp *)` and `Bash(cmp *)`. The same header of this skill, part of the math-proof plugin in anthropics/claude-plugins-official, sets `disable-model-invocation: true`.